**Q: Our company is on Claude Enterprise. Can we keep model inference in the United States without negotiating anything special?**

That depends on your plan type. Anthropic has made US-only inference generally available for Claude Enterprise, and it comes as a self-serve setting. Inference is the step in which the model processes a request and produces its response. Claude Enterprise organizations on usage-based plans can switch the setting on themselves, which keeps inference in the US. So if your Enterprise plan is usage-based, you can enable it yourselves. One caution applies: if your contract includes US-only terms, or your organization previously opted out of global routing, Anthropic says to contact your account team to confirm your settings and pricing before making changes.